**Stream or list: two ways to follow a run**

To watch a workflow run (one execution of an agent-written multi-agent program) in the Claude Managed Agents beta, either read the session's event stream or list the session's events. Waiting for a webhook will not work, since run events trigger none. The stream belongs to the primary thread, yet the run's threads report status there as well. You tell those reports apart by a thread field: `SessionThreadID` in C# and Go, `sessionThreadID` in PHP, `sessionThreadId` in Java, and `session_thread_id` otherwise.